# Incident review: gaps in Claude API traces from a Go ticket router

**Summary.** A Go service that routes support tickets reaches the Claude API in two ways: through the Anthropic Go SDK, and through an older raw HTTP helper. After the team enabled OpenTelemetry, its traces had three gaps.

**Finding 1: late registration.** A warm-up request ran through the SDK at startup, ahead of `otel.SetTracerProvider(provider)`. A tracer provider must be registered before the first call that should be traced, so the registration moved above the warm-up.

**Finding 2: no propagator.** The team had assumed that a tracer provider completed the setup. It does not connect Claude API spans to the service's trace. Those spans join through the `traceparent` header, which the Anthropic Go SDK sends only when a propagator is registered, and OpenTelemetry for Go registers none by default. Startup now makes both calls:

```go
otel.SetTracerProvider(provider)
otel.SetTextMapPropagator(propagation.TraceContext{})
```

**Finding 3: the raw HTTP helper.** The helper builds its own request and never touches the SDK, so it needed its own fix. For raw HTTP or another client, the active span's trace context is injected into the request headers directly:

```go
propagation.TraceContext{}.Inject(ctx, propagation.HeaderCarrier(req.Header))
```

The same `propagation.TraceContext{}` value therefore appears twice in the service. On the SDK path it is registered with `otel.SetTextMapPropagator`, and on the path without the SDK its `Inject` method is called on the outgoing request.

**Actions.**
1. Register the tracer provider before any SDK call that should be traced.
2. Register the propagator alongside it.
3. Add the `Inject` call to the raw HTTP helper before the request is sent.